Claude's organization data export does not apply to individual accounts on the Free, Pro, Max, or Ultra plans. It is limited to Primary Owners of Team and Enterprise plans. A person on one of the four individual plans who wants a copy of their data uses the separate process for exporting their own Claude data, covered in the Claude Help Center article "Export your Claude data."